**If I put a permission policy on a Managed Agents custom tool, is my own code off the hook for checking anything?**

Your code still has a job. Custom tools in Claude Managed Agents gained permission policies on December 9, 2026, and the policy settles who decides about each call:

- `auto` has the server check each call.
- `always_ask` has you approve each call yourself.

Whichever you choose, your application must run only the calls that are allowed. A handler that executes every custom tool call it sees would defeat the policy, so check that a call is allowed before running it.

Since that release, API responses have shown `always_allow` on custom tools with no policy. Users of the `ant` CLI were told to update it before their next `ant apply`.